A member working in Cowork confirms each write that Claude makes through a connector, such as creating an entry or editing a page in the connected application. Granting a connector write access in Claude Enterprise doesn't remove that confirmation step on its own. The exception is when one particular setting is turned on, named Allow "Always allow" for connector tools.